An entry that leaves out the tenant ID or the client ID keeps the local Microsoft 365 connector out of the settings in Claude Desktop on 3P. The app drops such an entry while it parses managed configuration, which is the only way this built-in connector activates. An administrator who finds the entry named as dropped in `main.log` should verify that it includes both identifying fields, `tenantId` and `clientId`.